Owen runs the backend for a booking application. His team exposes its tools at a web endpoint that answers ordinary requests and expects a bearer token, and he wants a Claude Code plugin to call it.

The matching type is the HTTP (REST API) Model Context Protocol (MCP) server, reached through standard HTTP requests. The plugin-dev mcp-integration reference calls it best for token-based auth and stateless interactions. The basic entry sets `type` to `http` and gives a `url`, and authentication goes in `headers`:

```json
{
  "api": {
    "type": "http",
    "url": "https://api.example.com/mcp",
    "headers": {
      "Authorization": "Bearer ${API_TOKEN}"
    }
  }
}
```

Owen substitutes his own endpoint for the example address. A server needing no authentication could omit `headers` and keep only `type` and `url`.